**Naming documents and criteria in a Claude Cowork vendor review prompt**

Two phrases in the vendor review prompt shape what Claude reads. Listing "SOC 2, questionnaire, DPA, and MSA" tells Claude to cross-read security evidence and contract terms together, so a control gap and a missing contract clause appear as one finding and not as two separate reviews. The phrase "against our risk framework" points the scoring at the framework document in the working folder. As a result, the vendor's tier and the go/no-go follow the company's own thresholds for data sensitivity and access.